A reviewer on a hiking-route planner flags a one-line logger that reads `response.diagnostics.cache_miss_reason.type` directly after every Claude API call. The author had tried it only on a request that was deliberately broken, where it printed a reason.

Cache diagnostics, which explains where a prompt diverged from the previous request, returns a result with two nullable levels. `diagnostics` itself is `None` in the Python SDK when the request omitted the object, on a first turn with `previous_message_id` set to `None`, or when nothing diverged before the last cache breakpoint. `cache_miss_reason` is `None` when the comparison was still running as the response was serialized. Both need a check before `type` is read from a `client.beta.messages.create(...)` response:

```python
if (
    response.diagnostics is not None
    and response.diagnostics.cache_miss_reason is not None
):
    print(response.diagnostics.cache_miss_reason.type)
```

The unguarded version would fail on the very first turn.